**Inspecting or removing an RBAC group's Claude Code managed settings**

When an organization needs to check what Claude Code managed settings a given RBAC (role-based access control) group has, or to remove them, the group's ID goes into /v1/organizations/claude_code/managed_settings/rbac_groups/{rbac_group_id}. Reading with GET yields `BetaClaudeCodeRBACGroupManagedSettings`, while removal with DELETE yields a different type, `BetaDeletedClaudeCodeRBACGroupManagedSettings`. The Anthropic TypeScript SDK offers these two beta operations as `rbacGroups.retrieve` and `rbacGroups.delete` under `client.beta.organization.claudeCode.managedSettings`.

```typescript
const { rbacGroups } = client.beta.organization.claudeCode.managedSettings;

await rbacGroups.retrieve(rbacGroupID, { ...params }); // GET
await rbacGroups.delete(rbacGroupID, { ...params });   // DELETE
```